Amara builds a recipe assistant for a food publisher. Her meaning-based search and her keyword search each return an ordered list, and she has been tuning hand-made weights to make their scores comparable.

Reciprocal Rank Fusion (RRF) replaces those weights. It is the merging technique used in the multi-index RAG pipeline from the Claude Academy course on Claude with Google Cloud's Vertex AI, meant for search methods with different scoring systems, such as vector search (cosine similarity scores) and BM25 (relevance scores). RRF uses each result's rank position, not its raw score.

Amara first builds a table of each text chunk with its rank from both searches. She then computes a combined score per chunk with `RRF_score(d) = Σ(1 / (k + rank_i(d)))`, where `k` is a constant, typically 60, and sorts the chunks from highest score to lowest.